**My user went to lunch in the middle of a Claude Managed Agents session and the pod vanished from our cluster. We use Anthropic's `cma-sandboxes` Helm chart. Did the agent's files vanish too?**

Files in `/workspace` are still there. The `cma-sandboxes` chart for Claude Managed Agents (beta) stops a session's pod after the session has been idle for 30 minutes, which is the default of the chart's `sandbox.idleTimeout` setting. The session's `/workspace` volume outlives the pod and stays until the session ends.

When your user sends the next message, the chart starts a pod on that same volume. This is part of session affinity: every message in a session goes to that session's sandbox.